An analyst at an online retailer is estimating how much its product-description generator could save on the Claude API. His spreadsheet holds multipliers copied from a note written months ago: 1.25x for a default prompt cache write, 2x for a 1-hour cache write, and 50% off for batch processing.

Each estimate he is building is a savings ceiling, the most that one cost lever could remove from the bill. Cache write rates and the batch discount feed directly into those ceilings, and such multipliers are current only as of the time they were written down. They can change.

Before computing anything, he opens Anthropic's current Pricing page and confirms each multiplier. Where the page differs from his note, the page wins. He looks up the cache-read rate there too, for the specific model in use, since that rate differs by model.